`clear_at` and `output_config` are methods of `BetaSystemMessageParam` alone in v2 of the Claude API Ruby SDK, the release for API version `2026-10-21`. `BetaSystemMessageParam` is the beta class for system messages, under `Anthropic::Beta`. Calling either method on a user or assistant message returned `nil` before v2, and it now raises a `NoMethodError`.

```ruby
system_message.clear_at   # BetaSystemMessageParam: defined
user_message.clear_at     # raises NoMethodError in v2
```